When a monitoring agent turns a bug ticket into an intent.md file and work flows through requirements, plan, build, test and review without a person starting each phase, something has to decide whether each output moves on or goes to a human. A deterministic check or an adversarial reviewing agent makes that decision, independently, between stages. Anthropic's AI-native SDLC playbook calls this a confidence gate and uses it in Stage 6: Maintenance, which runs headless.